# Troubleshooting: `claude plugin enable` exits with code 1

The Claude Code shell command `claude plugin enable <plugin>` exits `0` on success and `1` on failure. Match the output to a case below. A scope (`user`, `project`, or `local`) is the settings file the command writes to, and a dependency is another plugin that this one declares it needs. Claude Code enables those dependencies along with the plugin.

**`Plugin "formatter" is already enabled`**
The plugin is already on at the resolved scope, yet the exit code is still `1`. A script can add `--json` and count the run as a success when the result contains `"failureCode": "already_in_goal_state"` and `"alreadyInGoalState": true`. The mirror case exists for `claude plugin disable`, which prints `Plugin "formatter" is already disabled` and also exits `1`.

**`Plugin "formatter" is installed at project scope, not user. Use --scope project or omit --scope to auto-detect.`**
You passed a `--scope` where the plugin isn't declared and that doesn't take precedence over the scope that declares it. Re-run either way:

```bash
claude plugin enable formatter --scope project
claude plugin enable formatter
```

**The output lists `claude plugin install` commands**
At least one dependency isn't installed. Claude Code prints one install command for each missing dependency. Run them, then enable the plugin again.

**The output names a blocked dependency**
Your organization's plugin policy blocks that dependency, so the enable fails.

**A dependency is switched off at a higher-precedence scope**
When a dependency is set to `false` at a scope that takes precedence over the scope you are enabling at, the enable fails. Either enable the dependency at that higher scope, or pass `--scope` so that the command writes there.